**Troubleshooting the Agent Sandbox `v1beta1` move for self-hosted Claude Managed Agents**

These problems can arise while migrating sandboxes on Google Kubernetes Engine (GKE) off the Agent Sandbox add-on's `v1alpha1` API. Examples use the `cma` namespace.

**A `conversion webhook` error after the cluster upgrade.** It comes from the command that confirms GKE serves `v1beta1`:

```bash
kubectl -n cma get sandboxes.v1beta1.agents.x-k8s.io,sandboxclaims.v1beta1.extensions.agents.x-k8s.io,sandboxtemplates.v1beta1.extensions.agents.x-k8s.io,sandboxwarmpools.v1beta1.extensions.agents.x-k8s.io
```

Within the first few minutes, try again. An error-free result is the signal to proceed right away.

**The sandbox chart's `helm upgrade` fails.** If a conflict on `.spec.replicas` is the only complaint, redo the whole switch (delete warm pools, upgrade, restart deployments) and add `--force-conflicts` to `helm upgrade`. Whatever the failure, the migration waits for a successful upgrade.

**An empty patch is refused.** To store objects as `v1beta1`, a loop lists `sandboxes.agents.x-k8s.io` and the `sandboxclaims`, `sandboxtemplates`, and `sandboxwarmpools` types under `.extensions.agents.x-k8s.io` with `kubectl get "$type" -A`, then runs this on each object:

```bash
kubectl -n "$namespace" patch "$type" "$name" --type=merge -p '{}'
```

Correct the cause and loop again. You're finished when all lines end in `patched (no change)`.

**An admission policy blocks Secret edits.** This occurs in the last step, which rewrites owner references in each environment's namespace so that deleting a sandbox doesn't strand its volumes and Secrets. The loop normally selects `pvc,secrets,pods,services`. Drop `secrets,` from that list:

```bash
for object in $(kubectl -n cma get pvc,pods,services -o jsonpath='{range .items[?(@.metadata.ownerReferences[0].apiVersion=="agents.x-k8s.io/v1alpha1")]}{.kind}/{.metadata.name} {end}'); do
  kubectl -n cma patch "$object" --type=json -p '[{"op":"replace","path":"/metadata/ownerReferences/0/apiVersion","value":"agents.x-k8s.io/v1beta1"}]'
done
```

From then on, whenever a sandbox that predates the move is deleted, delete the Secrets whose names begin with `<sandbox-name>-nonce`. If they remain, the session can't get a new sandbox.